Data handling for dynamic workflows, the beta feature of Claude Managed Agents in which an agent writes and starts programs that run many agents, is described by two statuses. Under zero data retention (ZDR), the status is "Not eligible," with an exception for self-hosted Managed Agents under Legacy ZDR. Under HIPAA, the status is also "Not eligible," and no exception is listed for it.